**Incident write-up: a plugin removed from a Claude Tag Bundle and not restored**

*Background.* The team manages Claude Tag Bundles, the sets of instructions and access that Claude Tag applies in Slack, through the Claude Tag API (beta, Claude Enterprise organizations only). The organization stores its data outside the US.

*What happened.* An engineer wanted to trade one plugin for another and sent Update Bundle Plugins a list without the old plugin and with the new one. The response was `503`, and the Bundle still held the old plugin. Assuming an outage, the engineer split the work in two. The first request only dropped the old plugin, and it succeeded. The second request added the new plugin and returned `503` on each of several attempts. Sending the old plugin back failed the same way, because it now counted as an addition.

*Causes.*

1. An organization with data stored outside the US gets `503` whenever a request adds to a Bundle, however often it retries. Its remove-only requests go through.
2. Under such restrictions, a replacement that adds and removes is rejected in full, which explains why the first attempt removed nothing.
3. Nobody had checked whether removal was reversible. Restricted organizations can't add repositories, plugins, credentials, or domain entries, so what they take out might stay out.

*Note for other teams.* The status code could differ elsewhere. Where several restrictions fit, the earliest in this order decides: restricted compliance configuration, use of a customer-managed encryption key (CMEK), CMEK approval or a setup where a key can't be ruled out, non-US storage, cloud sessions not enabled.

*Follow-up.* The team asked its Anthropic account team which Bundle changes the organization can make.